Jonas, a product-minded tech lead, wants Claude to move cards on his team's GitHub Projects v2 board after finishing each task in a Claude Code cloud session. The first attempt fails with a 403 starting `GitHub GraphQL is not available from Claude Code sessions`. He guesses the problem is permissions and sets his own `GH_TOKEN`. The 403 comes back unchanged.

The token was never the issue. The GitHub proxy, which carries all GitHub operations in Anthropic-hosted environments, applies its GraphQL restriction to every request passing through it, whatever credentials are supplied.

The error names a REST fallback, `gh api repos/{owner}/{repo}/...`, but that only helps where a REST API exists. Projects v2 exists only in GraphQL, so Claude can't reach it through the proxy.